A machine learning engineer wants to run his vision model on live video from sessions in a Windows app built with the Zoom Video SDK. He asks which part of the SDK hands over individual frames, because his model needs the image data one frame at a time.

According to the Raw Video Capture example in the partner-built Zoom plugin, found in Anthropic's knowledge-work-plugins repository, the answer is the Raw Data Pipe. The example says to use it when frame-level access is needed, and it lists four cases: AI/ML video processing, custom video effects, recording to custom formats, and video compositing. His project is the first case. The pipe delivers raw YUV420 frames, which keep brightness and color in separate buffers. He obtains it for a user with `GetVideoPipe()` and subscribes a delegate object that receives the frames.